**Q: How should columns be aligned in a pitch deck table, and how wide should the table be?**

Anthropic's pitch-deck skill, in the Pitch Agent plugin of the financial-services GitHub repository, sets alignment by column type. Text columns are left-aligned, both the header and the content. Numeric columns may be right-aligned or center-aligned, with the header matching whichever alignment the content uses. As for width, the table fills its designated section of the slide completely. These guidelines apply to actual PowerPoint table objects, which the skill makes mandatory, and the XML implementation is described in its reference file `xml-reference.md`.